**Found a bug: our Inference hooks server has been sending `reference_id` values with spaces in them. Were those blocks thrown out?**

No, provided each response was HTTP 200 with a parseable verdict whose `action` was `deny`. In Inference hooks, a Claude Enterprise feature in which Anthropic asks your AI security server for an allow or deny verdict, a deny is never discarded over a formatting problem in its optional fields.

A malformed `reference_id`, such as one with characters outside `[A-Za-z0-9._:/-]`, is silently dropped. A `deny_reason` over 500 characters is truncated. The `action` is still honored in both cases, so those requests were denied. What you lost is the identifier itself, and because the drop is silent, validate the value on your side before sending it.